**Our Compliance API transcript shows `not_captured` on a turn. So I can report that nothing was ever stored for it, right?**

That conclusion goes too far. In a local session transcript (a session on a user's machine, retrieved by a Claude Enterprise organization), a message with `provenance.type` of `content_unavailable` and `provenance.reason` of `not_captured` tells you only that no content is available for that turn.

The same reason is reported when Anthropic's data-handling policies withhold content from the Compliance API, so a record may exist even though you can't retrieve it. This can apply to individual turns inside a session that was otherwise captured normally. Describe such a turn as unavailable through the API rather than as never stored.